`createTable` in the S&P Global tear-sheet skill applies a fixed layout to every table it returns. The table spans 100% width, and body rows alternate between white and F2F2F2, with odd-indexed rows shaded, always through `ShadingType.CLEAR`. Each cell has a single, size-1 border in CCCCCC on all four sides and margins of 40 at top and bottom and 80 at left and right.

```javascript
const cellMargins = { top: 40, bottom: 40, left: 80, right: 80 };
// ...
const fill = rowIdx % 2 === 1 ? COLORS.TABLE_ALT_ROW : "FFFFFF";
```